**Isn't it redundant to call `.text()` two times when printing a Claude response in Java? Surely `IO.println(block.text())` is enough.**

The two calls do different jobs in the Anthropic Java SDK, so keep both. The first, `block.text()`, is made on a content block from `message.content()`, and it is followed by `.ifPresent(...)`, which runs your lambda when the block has a text block to give you. The second, `textBlock.text()`, is made inside that lambda and yields the text that you print.

```java
Message message = client.messages().create(params);
for (var block : message.content()) {
    block.text().ifPresent(textBlock -> IO.println(textBlock.text()));
}
```

In this snippet, `client` comes from `AnthropicOkHttpClient.fromEnv()` and `params` is a built `MessageCreateParams`. The loop visits every content block in the Claude API reply.